At a weekend fishing tournament, anglers text in their catches, and an app built on the Claude API with `claude-opus-5-6` fills the leaderboard. One message reads only "smallmouth bass, north cove", yet the record shows a weight that nobody reported.

The app uses structured outputs, which hold Claude's JSON to a schema, and its schema demands a number for `weight` with no other choice. That is the likely cause: when the input has no value for a property that can't be `null`, `claude-opus-5-6` might make one up. The repair keeps `weight` in the schema's `required` list and lets its value be `null`. The same treatment suits every property that a text might omit, such as length or lure. The leaderboard code can then show `null` as "not weighed".